**Customers submit their key details through a web form and our backend registers them for EFS. Key identifiers seem harmless, so is input validation really needed?**

It is. When you register a customer's key for Enterprise Frontier Safeguards (EFS) through the Claude Platform Admin API, allow only letters, digits, `:`, `/`, `.`, `-` and `_` in the values they send. The risk comes from the `ant` CLI: given a value like `@.env`, it reads it as a file name and sends that file's contents. A plain Python check rejects such input:

```python
import re

def is_safe_key_value(value: str) -> bool:
    return re.fullmatch(r"[A-Za-z0-9:/._-]+", value) is not None

is_safe_key_value("@.env")  # False
```

Passing this check says nothing about ownership, so also confirm that the cloud account in the values is the customer's.